**Renaming or archiving a workspace on Claude Platform on AWS: is that AWS Console only, or can I script it?**

You can script it. Claude Platform on AWS offers three places to create, rename, and archive workspaces:

- the **Workspaces** page in the AWS Console
- the workspace endpoints of the Admin API, which are the route for automation
- the **Workspaces** page in the Claude Console at `platform.claude.com`, provided you signed in with the Admin role

The Claude Console has two roles, Admin and Developer, and these three actions there need Admin. What either role can view and manage on that page also depends on the principal's IAM policies. Any workspace you create is bound to the AWS region of the endpoint called to create it.